Hana maintains a game server and works on it remotely from Claude Desktop. After an update in December 2026, a deployment skill that she relied on was missing on the remote machine. It had come from a plugin's repository and had always loaded there before.

Claude Desktop v19.56994.1 (2026-12-22) changed SSH sessions, which are Code sessions on a remote host, to load the same plugin skills as sessions on the local computer. What matters now is the plugin's marketplace entry. If that entry lists only some of the skills in the plugin's repository, the unlisted ones may no longer load on SSH hosts.

Hana's skill sat in the repository but wasn't named in the entry. To get it back, she installs a plugin that lists that skill.